You can test whether an MCP (Model Context Protocol) server connects before you have an Anthropic API key. In the Python MCP tutorial client, a run without `ANTHROPIC_API_KEY` still connects and lists the server's tools, and only querying Claude requires the key. This works because the Anthropic client is created only at the moment it is first needed. The class responsible is `MCPClient`, which also keeps the server connection, the tool list and the conversation:

```python
client = MCPClient()
await client.connect_to_server(sys.argv[1:])
```